"Rereading a stored prompt costs a tenth of the input price," says a slide that a founder prepared about her tabletop-rules chatbot, which can run on Claude Fable 5.2, Claude Opus 5.6 or Claude Sonnet 5.6. Her developer asks to correct it.

Prompt caching charges cache reads as a share of the model's base input price, and the share depends on the model. Ten percent is the general rate, with two groups of exceptions:

- 5%: Claude Opus 5.6, Claude Opus 5.5, Claude Sonnet 5.6, Claude Sonnet 5.5
- 2.5%: Claude Fable 5.2, Claude Mythos 5.2, Claude Fable 5.1, Claude Mythos 5.1

All three of the chatbot's models are exceptions. Per million tokens read, Fable 5.2 costs $0.20 (2.5% of $8), Opus 5.6 also costs $0.20 (5% of $4), and Sonnet 5.6 costs $0.10 (5% of $2).